**Q: What was the IRC trying to find out with its Claude pilot?**

Kristy Crabtree, global lead of technology for programs at the International Rescue Committee (IRC), said, "We went into this truly as an experiment." She named three questions for the 2025 Claude Enterprise pilot. The first was whether Claude could efficiently generate high-quality visualizations from data in inconsistent formats taken from tally sheets. The second was whether people would trust those visualizations. The third was whether they would bring the visualizations into their decision-making around programs.